**When xlsx-author applies**

The xlsx-author skill, from the earnings-reviewer plugin in Anthropic's financial-services repository, is meant to be used when two conditions hold together. First, the run is headless, which the skill labels "managed-agent / CMA mode". Second, an Excel workbook has to be delivered as a file artifact, meaning a saved file, rather than by editing a live workbook through the tools whose names match `mcp__office__excel_*`.